GDPval-AA measures performance on complex knowledge work, and Anthropic uses it alongside its internal Real-World Finance evaluation to assess how well Claude creates deliverables. On February 5, 2026, Anthropic said that with Claude Opus 4.6, structured outputs like spreadsheets and presentations came out right more often on the first pass. It showed side-by-side first-pass outputs from Claude Opus 4.5 and Claude Opus 4.6 on a commercial due diligence task evaluating a potential acquisition, work it said would typically take a senior analyst two to three weeks.